**Q: The panel above the Eval table in my claude-api skill eval report shows my internal metric ids, and nobody else can tell what they mean. Should I hand-edit the HTML?**

Fix the inputs to the report instead. In the full viewer built by `build-report.mjs`, the metric panel above the Eval table should read cleanly without explanation, and a cryptic metric id needs a `label`.

Rendering problems like this one are fixed in `_state.json` or in the runner's `grade` output, the `{metric_id: number}` dict that maps metric ids to scores. After the change, rebuild the report against `.claude/hillclimb/<flow>/`, where `<flow>` is your eval's name. Open the new `report.html` and check that someone unfamiliar with your ids could understand the panel.